A `failed` result is the way to end an async tool call early on the Claude Messages API. An async call is one that the application first answered with a `tool_result` of `status: "running"`, planning to send the outcome afterward. When the application stops work on a conversation while such a call is running, it should write a `failed` result for the call. The one exception is when the application can still send the call's real outcome.